Two teams at a drone-repair company share an account. One runs heavy transcript summaries on a particular Claude model; the other uses that same model as the stand-in when its technician chat gets a declined question. Whenever the summaries run, technicians see more refusals.

Capacity explains it. In server-side fallback, the beta Messages API feature enabled with `fallbacks` and the `server-side-fallback-2026-07-01` beta, every attempt counts against the rate limits of the model that runs it. The requested model's attempt draws on its limits, and the retry draws on the fallback model's. If the fallback model has no room left, the app receives the refusal.

The fix is to estimate how many refusals the technician chat produces and size the fallback model's limits to cover them on top of its other traffic. Separately, a rate limit on the first model triggers no fallback; that error comes back as usual.